Suppose Claude, with thinking enabled on the Claude API, asks for a weather lookup and the application has just obtained the forecast. Sending the forecast alone is not enough. The next request repeats all blocks from the first turn, including the thinking block that Claude produced with its tool request, and adds the forecast as a `tool_result`. This step, in which thinking travels back with its matching results, is tool result handling.